**Claude Sonnet 5.5 and per-turn reminders**

Claude Sonnet 5.5 has a limit on how per-turn reminders should be used on the Claude API: do not send one after every tool result. The limit covers both append-only forms that keep preserved thinking intact by leaving the earlier conversation unchanged. One is the beta turn-scoped system message with `clear_at: "next_user_message"`, and the other is a text block placed after the `tool_result` blocks and left in place.